**Keeping a long-running Claude agent in bounds**

An agent that runs for many turns faces two concerns: staying within the context window that limits what Claude can see, and remaining affordable past turn ten. On the Claude Platform, the techniques that address both are called context-management patterns. Developers can learn four of them in Claude Platform 101, a Claude Academy course on building with the platform.